"Can I just write 443 on every line?" asks a developer filling in a firewall spreadsheet for a concert hall's seat-map assistant. The hall is deploying an MCP tunnel in Claude Enterprise so that Claude can call its internal MCP tool servers.

The shortcut works for every line but one. Connections to Anthropic use 443 TCP: the tunnel client to `elm.relay.anthropic.com` and `maple.relay.anthropic.com`, and the setup component to `api.anthropic.com`. Registry traffic to `us-docker.pkg.dev` or an internal mirror uses 443 TCP, and so does cosign verification through `us-docker.pkg.dev` and `tuf-repo-cdn.sigstore.dev`.

The exception is the runtime hop from `mcp-proxy`, the stack's proxy, to the hall's MCP servers. Its port and protocol are whatever the routes configure. For that line, the developer copies the values from the route for the seat-map server.